**Text that opens with a handle**

A Claude API request field may need to begin with a handle like `@username`. The `ant` CLI uses a leading `@` for file references, so inside a stdin document or a structured flag value, `--message` for one, the character needs escaping to travel as text. Choose the form by the quoting in the YAML or JSON, and disregard the shell's quoting:

```yaml
text: "\\@username"   # double quotes, YAML or JSON
text: '\@username'    # single-quoted YAML
text: \@username      # unquoted YAML
```

Double quotes call for two backslashes, and the other two styles call for one.